The Claude API prompt cache, which lets a call skip reprocessing an unchanged prompt prefix, is sensitive to four kinds of change. It can restart when the model is switched, when the tools change, when a request setting changes, or when anything already sent is edited. Two habits protect it: hold the configuration steady across the conversation, and keep history append-only, so that new content is added at the end and earlier content stays untouched.